**From 50 to more than 100 AI use cases**

More than 100 AI use cases surfaced organically across one retail services business that adopted Claude, up from the 50-plus active ones, of varying maturity, found in early 2026, Anthropic's case study reports. The earlier count came from an enterprise AI diagnostic, which also showed a need for governance, fluency and clearer priorities. Advantage Solutions commissioned that diagnostic with Tenex, an AI transformation firm.